**HTTP-level names reserved for MCP Events**

Some of the identifiers held by the Model Context Protocol (MCP) Events extension live at the HTTP layer and not in JSON-RPC messages. There are two: a header and a well-known path. The path is `/.well-known/mcp-webhook-receiver.json`, and the header is `X-MCP-Subscription-Id`. Both appear in the reservations of SEP-3415, the Final proposal from 2026-10-05 that defines how an MCP client subscribes to events such as a Slack message or a PagerDuty incident.